"If I let the agent read these three ski-resort websites, can the code it runs reach them too?" The question comes from a developer building a lift-pass price tracker, whose agent so far gets nothing back from the web.

Yes. In a Claude Managed Agents environment with `limited` networking, a host added to `allowed_hosts` is open to the sandbox as well as to the `web_search` and `web_fetch` tools.

The same list explains the empty results. Under `limited` networking, those two tools reach only the hosts named in `allowed_hosts`, and with none listed they return no page and no search result. An environment created like this in TypeScript lists no hosts:

```typescript
networking: { type: "limited", allow_package_managers: true, allow_mcp_servers: true }
```

The fix is to name the resort sites in `allowed_hosts` and to set both web tools to `enabled: true` on the agent.